**`Type::OrSymbol`, `Type::TaggedSymbol`, and `type_` in Claude Ruby SDK v2**

`Type::OrSymbol` and `Type::TaggedSymbol` were Sorbet aliases on the single-member enum modules, nearly all of them on beta Managed Agents classes. In v2 of the Claude Ruby SDK (API version `2026-10-21`), they are gone with those modules, and the fields are a `Symbol`. `OrSymbol` also allowed a `String`, so `.new(type: "text")` no longer type-checks. Drop the keyword or pass `:text`. In RBS, the `type_` alias of each class is removed, and the field is the literal, such as `:text`.